**Q: Our repo already runs everything through pytest. Do I have to adopt a dedicated eval framework to evaluate our Claude integration?**

No framework is required. An eval for a Claude app needs input examples, a grader, and a runner, which is the code that sends each input through your app. The runner is usually a plain Python script, but a pytest suite, a CLI or anything else that suits your stack is equally valid. Since your project is built around pytest, a pytest suite is a natural fit. The `claude-api` skill's `/claude-api build-eval` command follows the same rule: Claude reads how your codebase is already structured and fits the eval into it instead of imposing a framework.